Ben, a product manager, typed with a Sonnet model all afternoon and had not been using the newest generation of it. Heading out for a walk, he wants to continue by speaking and wonders which model will answer him.

When Claude's voice mode is turned on, it starts with the model last used in text chat, for example Sonnet, Opus, or Haiku, and automatically switches to the latest generation of that model. Ben's spoken conversation therefore starts with Sonnet, in its latest generation rather than the older one he was typing with.

If he wants a different model, he can tap the model selector during the voice conversation. Voice mode is a beta feature on all plans, the available models follow his plan, and Claude Fable is not currently available in it.